A property manager read an older article about handing Claude tasks from her phone and went looking for that feature in Claude Cowork. She can't find it and wants to know how to start work and check progress while she visits buildings.

The feature she read about was Dispatch, which let a user keep one continuous conversation with Claude across phone and desktop. According to Anthropic's update of December 11, 2026, Dispatch in Claude Cowork is retired. The same update says Claude Cowork can now run in the cloud, so users can start and check on tasks from web, desktop or mobile. The property manager can begin a Claude Cowork task on any of those three and check on it from her phone while she is out.